The `tax-prep` skill in Anthropic's small-business plugin, kept in the GitHub repository anthropics/knowledge-work-plugins, instructs Claude not to calculate a tax number from unreconciled books. The skill calls this rule "the entire reason this is a chain." Its chain has two links: `month-end-prep` first confirms that the books are closed and reconciled, and `tax-season-organizer` then prepares the tax materials from those closed numbers.